The rate limit of List Plugin Versions (`GET /v1/organizations/plugins/{plugin_id}/versions`) is 300 requests per minute. It is counted for the organization the key was created in, or for the parent organization if the key has no organization of its own. The allowance is not reserved for this endpoint: all `GET` and validation requests in the Claude Plugins API share it. The Plugins API is limited to Claude Enterprise organizations without HIPAA readiness enabled.